**Q: If my private policy prompt for scan-plugins asks for extra output fields, will they appear as new keys in the verdict?**

No. The scan-plugins action in anthropics/claude-plugins-community defines the shape of its review output in `policy/schema.json`, and the model's answer contains that schema's five required fields only. A private prompt passed through the `policy-prompt` input replaces the bundled `policy/prompt.md`, but it does not extend the set of fields. Whatever the private prompt asks for beyond those five fields goes into `violations`. When you add checks to your own prompt, look for their results in `violations` rather than under a new key.